Nadia has finished a Kotlin weather helper for Claude and starts it through Gradle while she tinkers. Now her team at a landscaping company wants to use it daily, and she needs something she can launch with plain Java.

The Model Context Protocol (MCP) Kotlin weather server tutorial covers both stages. Its entry point calls `runMcpServer()`, the function that creates the server, registers the tools and opens the stdio transport:

```kotlin
fun main() = runMcpServer()
```

During development, Nadia runs the server directly:

```bash
./gradlew run
```

For production use she builds the shadow JAR, using the `com.gradleup.shadow` plugin listed in `build.gradle.kts`, and starts it with Java:

```bash
./gradlew build
java -jar build/libs/weather-all.jar
```

The project requires JDK 17 or higher. This server uses MCP protocol version 2025-11-25, so clients that support only 2026-07-28 cannot connect to it.